A marketer for a ticketing website cannot decide whether a blue or a green payment button sells better. She has access to Claude but no idea how to phrase the request.

The Growthbook plugin in the Claude marketplace connects Claude to GrowthBook, an open source feature flagging and experimentation platform, and its listing gives four sample requests. One matches her case: "Create an A/B test comparing two checkout button colors - control with `#007bff` and variation with `#28a745`". The request names both versions under comparison, the control and the variation.

The other three are equally plain sentences to Claude:

- "Create a feature flag called `new-checkout` that defaults to `false`"
- "Summarize my last 20 experiments"
- "Search the GrowthBook docs for how to set up a fact metric"

She can keep the wording of the button example and substitute her own two colors.